**Forum answer: adding Claude spend controls to an internal admin portal**

*Question.* Our portal has a PHP front end and a Java back end, and a Rust rewrite is planned. We are on a seat-based Claude Enterprise plan. We want a screen to change members' spend caps, a screen for their requests for more, and a daily cost graph. What do we call?

*Answer.* The first two screens belong to the Spend Limits API, which sets per-member limits, reveals where each limit is inherited from, and handles requests for a higher one. Its eight endpoints line up with your two screens. Four sit under `/v1/organizations/spend_limits` for reading limits and for setting or clearing a per-user override. Four sit under `/v1/organizations/spend_limit_increase_requests` for listing, reading, approving and denying requests.

The graph is a reporting task. For per-user and time-bucketed usage and cost figures, use the Analytics APIs or the Usage and Cost Analytics API.

All three of your languages have an entry point in the SDK's beta organization namespace:

- PHP: `$client->beta->organization->spendLimits`
- Java: `client.beta().organization().spendLimits()`
- Rust: `client.beta().organization().spend_limits()`

When you port from Java to Rust, watch the final call, which changes from `spendLimits()` to `spend_limits()`.

Because your plan is seat-based, usage credits have to be on. Go to claude.ai Organization settings at https://claude.ai/admin-settings/usage and find the toggle, which reads either "Enable extra usage" or "Turn on usage credits". If you cannot switch it on yourself, your primary owner, an organization owner or your Anthropic account team can help.